**Q: Which kits in Anthropic's `uplifting-biomolecular-modeling` release matter for Binder Gauntlet, and is RFD4-Proteina among them?**

The Binder Gauntlet guide for miniprotein binder design picks out four groups from that release of accelerated builds:

- **Generators:** RFdiffusion, RFdiffusion3, BindCraft (the `colabdesign` kit), PXDesign, BoltzGen, Proteina-Complexa, Genie 3, mosaic and the ESM cookbook's gradient-guided binder design through ESMFold2
- **Sequence design:** ProteinMPNN, with its soluble weights
- **Structure prediction:** ColabFold, Boltz-2, Chai-1, Protenix, OpenFold3 and ESMFold2, including ESMFold2's fast, alignment-conditioned and no-alignment variants
- **Interface scoring:** AF2 initial guess

RFD4-Proteina has no kit in the release. Install it from its own GitHub repository, RosettaCommons/RFD4-Proteina, and read its model card at huggingface.co/nvidia/RFD4-Proteina.